Under its normalization patterns, the datapack-builder skill in Anthropic's investment-banking plugin (financial-services repository) names six common adjustments to EBITDA. In the order listed, they are restructuring charges, stock-based compensation, acquisition-related costs, legal settlements and litigation, asset sales or impairments, and related party adjustments. The skill, which builds Excel data packs for investment committee review, gives separate guidance on how to treat each of the six.